**Q: Surely the Docker Compose hosts we added to our Claude Enterprise MCP tunnel pick up the new certificate option automatically once the second install is live?**

They don't. Added Docker Compose hosts still use the first install's certificate authority (CA), so you move each one yourself. Wait until the second install passes the setup page's tool call test. Then, with each host's own name and directory, remove the host and add it again from the second install, which becomes the new first host. Move the hosts before you remove the first install. During that removal, an Owner revokes the first install's CA if nothing else uses it.